A type constraint written inside a `oneOf` branch is not enforced when that branch does not match, since a branch rejected for a wrong type looks identical to a branch that simply does not apply. Authors of Model Context Protocol (MCP) tools avoid this by putting the property types in a root-level `properties` and leaving only presence checks, such as `{ "required": ["id"] }`, in each branch. The 2026-07-28 schema gives this as the way to use composition keywords in a `Tool`'s `inputSchema`, the JSON Schema for its parameters.